The RBAC Group members endpoints belong to the beta organization part of the Claude API, and they manage which Users are in an RBAC Group. Three operations make up the set: List RBAC Group Members, Add RBAC Group Member and Remove RBAC Group Member. The first returns the members of a group, the second puts a User into a group, and the third takes a User out of one. All three paths begin with `/v1/organizations/rbac_groups/{rbac_group_id}/members`, where `{rbac_group_id}` identifies the group.